**Q: Skeptic here. Language models already memorized plenty of text, so what does bolting a document lookup onto Claude buy me?**

It gives the model access to information beyond its training data. The technique is retrieval augmented generation (RAG): relevant material is retrieved from an external knowledge base at runtime and passed to the model with the query. This reduces reliance on memorization, improves factual accuracy, and grounds the response in evidence. RAG is particularly useful when a task needs up-to-date information, domain-specific knowledge, or explicit citation of sources. Your skepticism does apply in one place. How well RAG works depends on the quality and relevance of the external knowledge base and of the knowledge actually retrieved at runtime.